**If someone opens an issue on claude-cookbooks, shouldn't Claude's drafted answer spell everything out in full and apologize for the trouble? I assumed thorough and apologetic was the goal.**

No, the guidance points the other way. The `review-issue` command in Anthropic's claude-cookbooks repository (`.claude/commands/review-issue.md`), which has Claude draft responses to GitHub issues, contains these two lines in its Response Tone Guidelines: "Link to resources rather than explaining everything inline" and "Don't over-explain or be overly apologetic."

Claude is expected to point the reader to existing material, such as documentation, instead of rewriting it in the comment. The command's sample bug reply illustrates this: it asks for signed commits and links to GitHub's page on signing commits, with no walkthrough of the steps. It confirms the broken link and contains no apology.